**Which model actually produced the September Sonnet results?**

A developer building a warehouse scheduling agent on the Claude API is reviewing evidence for Claude Sonnet 5.5. Before citing Anthropic's September 24, 2026, benchmark runs, he wants to know whether they tested the released model and whether a different model quietly handled some of the work.

Anthropic's cost and intelligence guide for Claude Platform states two conditions for those runs. They used a pre-release build of Claude Sonnet 5.5. Also, no attempt in them was answered by a fallback model, meaning another model responding in place of the one under test.

His review can attribute every attempt to Claude Sonnet 5.5, with the note that the build was pre-release. To learn how the model performs on scheduling, he should run his own warehouse tasks on Claude Sonnet 5.5 and compare quality and cost per completed task.